**Q: I assumed `client.Messages` and `client.Beta.Messages` in the Anthropic C# SDK share one set of types, with the beta path just unlocking extras. Is that right?**

That assumption is wrong: each path has its own types. In the official C# SDK for the Claude API, calls on `client.Messages.*` use the non-beta types from `Anthropic.Models.Messages`, such as `TextBlock` and `ToolUseBlock`. Calls on `client.Beta.Messages.*` use the types from `Anthropic.Models.Beta.Messages`, such as `BetaMessage` and the `BetaTool*` classes. Decide which path the feature requires, then import the namespace that matches:

```csharp
// for client.Messages.*
using Anthropic.Models.Messages;
```

```csharp
// for client.Beta.Messages.*
using Anthropic.Models.Beta.Messages;
```

Here `client` is an `AnthropicClient`.